"Can you trust what AI tells you?" is an entry in Claude Academy's "How AI works" collection, listed under "Learning the basics." It takes up a familiar situation: a person asks an AI a question, and the reply arrives confident, well-organized, and maybe even cited. The entry addresses whether an answer like that can be trusted.